**Q: I just started using Anthropic's TypeScript library and one paragraph in the docs confused me. Where do the official docs live, and how do I tell someone it could be clearer?**

The documentation for the Anthropic SDK for TypeScript, published on npm as `@anthropic-ai/sdk`, is at platform.claude.com/docs/en/api/sdks/typescript. The SDK's code is in the GitHub repository anthropics/anthropic-sdk-typescript, and that repository's CONTRIBUTING.md gives one route for documentation feedback: "To suggest changes, open an issue." To get the confusing paragraph looked at, open an issue that describes the change you are suggesting.